**What does a `.worktreeinclude` file actually look like?**

Is it JSON, YAML, something else? I want Claude Code to bring two env files and one secrets config into new worktrees, and a sample would help.

It's plain text in `.gitignore` syntax with one pattern on each line, saved in the project root. For your case:

```text
.env
.env.local
config/secrets.json
```

The first two lines pick up the env files and the third picks up the secrets config. Each new worktree that Claude Code creates with git receives copies of them. Check that all three are gitignored, because Claude Code copies a file only when it both matches a pattern and is ignored by git.